**I counted the tokens in my tool output and budgeted for exactly that. Is that accurate for async results, and does line count matter?**

Budget a little more. With async tools on the Claude API, a slow call gets a running result first (`status: "running"`) and one or more late results afterward. The API adds short text of its own to both kinds, and that text counts toward input tokens, so each result costs more than your output alone.

Line count matters for late results, where the API adds one or two tokens for every line of your output. A JSON report pretty-printed across 120 lines picks up 120 to 240 tokens from that rule, while the same data on one line picks up one or two. You don't write or parse the added text.